Claude Tag, which lets a team give Claude tasks in workspace threads, shows a plan first when the task is a bigger one. People can read the plan and adjust the approach up front. Steering remains possible after the work has begun, since they can also redirect Claude while it is working.